Workspaces in an organization are archived rather than deleted when managed with the Anthropic Rust SDK, and searching the workspaces resource for `delete` turns up nothing. Retiring one means a POST to `/v1/organizations/workspaces/{workspace_id}/archive`, which yields a `BetaWorkspace`. The beta call for that request is `client.beta().organization().workspaces().archive(WorkspaceArchiveParams)`.

```text
archive(WorkspaceArchiveParams)
  POST /v1/organizations/workspaces/{workspace_id}/archive
  -> BetaWorkspace
```